**Is there a separate package for content blocks or caching in the Anthropic Java SDK?**

*I've been hunting for something like a "tools" or "cache" package. I need to build text blocks, send tool results back to Claude, and mark a block for caching, all on the non-beta API. Where did they put those classes?*

They sit together with the other non-beta message types, in `com.anthropic.models.messages`. The content block types `TextBlockParam`, `ContentBlockParam`, `ToolUseBlockParam` and `ToolResultBlockParam` are there, and so is `CacheControlEphemeral`, which marks a block as cached.

```java
import com.anthropic.models.messages.CacheControlEphemeral;
import com.anthropic.models.messages.ContentBlockParam;
import com.anthropic.models.messages.TextBlockParam;
import com.anthropic.models.messages.ToolResultBlockParam;
import com.anthropic.models.messages.ToolUseBlockParam;
```

One import prefix in the Java SDK thus covers text, tool-use and tool-result blocks as well as the cache marker for requests sent through `client.messages()`.